**Is there one switch in Claude Code that lets sandboxed commands use any Unix socket? What's the risk?**

The switch is `sandbox.network.allowAllUnixSockets`, a Boolean that defaults to `false`. Setting it to `true` lets sandboxed commands connect to every Unix socket. The main risk is that this includes the Docker socket, which can give control of the host.

While it is `false`, the sandbox blocks Unix-socket connections, and the details depend on the platform. On macOS, everything is blocked except the paths listed in `sandbox.network.allowUnixSockets`, so that list is the narrower option there. On Linux and WSL2, the seccomp filter does the blocking and the path list is ignored. The key is accepted in any settings file, with limits on project and local settings.